**Testing Claude against answers you already know**

When the books for a month are closed and the cause of every variance is known, you can judge a draft explanation against those causes. That makes variance commentary for a cost center in a closed month a sound first task for Claude, with the ledger connected and the team's templates added to a project. One precaution applies to the trial: the approved commentary for the month being tested should not be among the project's files.